A backend that calls Claude through Microsoft Foundry and needs a profile per end customer has to register those customers somewhere else. For a deployment hosted on Anthropic, that place is an organization on the Claude API. If you also serve end customers on the Claude API, use the organization that serves them there, so each customer has one profile and one ID. The detour exists because Foundry doesn't provide the `/v1/user_profiles` endpoints.